Zoom's token response reports a lifetime in `expires_in`, while an app checking a token later needs the moment at which it expires. The Express.js OAuth example in the Zoom plugin's authentication guide (Anthropic's knowledge-work-plugins repository) converts one into the other after a successful code exchange:

```javascript
expiresAt: Date.now() + (expires_in * 1000)
```

That timestamp is saved for each user next to the access token and the refresh token, with a database named as the secure place to keep them. The saving is done by `storeTokens(req.user.id, ...)`, and a redirect to `/dashboard` follows it.